**Shared skills in Claude are view-only**

A skill in Claude packages your process so that other people can run it on their own launch work and get results in the same format. Once shared, a skill is view-only for the people who receive it. Teammates such as channel leads therefore run the process as you wrote it. Sharing is available on Team and Enterprise plans unless skill sharing is off for your organization.